Every `web_tools` setting has to go when an `anthropic-messages` model gateway rejects web tools and you upgrade self-hosted Claude Managed Agents from 0.16.0 or earlier; model calls from the new release can fail otherwise. Removing the settings affects agents in two ways. An agent that names a web tool and leaves that tool on is refused by your server. Any other agent loses the web tools, and no error reports the loss.